An agent that runs through many steps on the Claude API carries its accumulated history forward with each request, and an extended chat does the same. Sooner or later that history nears the limit of the model's context window, the space that holds the conversation plus Claude's new output. For these two cases, agentic workflows and conversations that run long, Claude Platform's main approach to managing context is server-side compaction.